When the sandbox is enabled in a local Claude Desktop Code session on macOS or Linux but doesn't come up, shell commands lose its limits, and no event reaches the administrator's collector. From Claude Desktop 18.19841.1 onward, the session shows a **Claude Code notice** in that situation. Two gaps matter to administrators. Commands can still run unsandboxed in a session that shows nothing, as happens on Windows devices. And where every shell command fails because the `bubblewrap` package is unable to start, the session does not display this notice either.